**Q: My understanding is that Zoom Whiteboard has its own MCP endpoint, so I shouldn't expect whiteboard requests to go through the main Zoom MCP server in the Claude plugin. Correct?**

Correct. The `zoom-mcp` skill in the partner-built Zoom plugin (anthropics/knowledge-work-plugins) states that the Zoom MCP endpoint and the Whiteboard MCP endpoint are separate, and it describes Whiteboard as a separate MCP surface.

Because of that split, the skill routes Whiteboard-specific requests to a dedicated skill, `zoom-mcp/whiteboard`, whose file is `whiteboard/SKILL.md`. The plugin's README also lists a separate environment variable, `ZOOM_WHITEBOARD_MCP_ACCESS_TOKEN`, for that surface. The main server at `mcp-us.zoom.us` stays focused on semantic meeting search, meeting-linked assets and recording resources.